# How to share a video clip with sound in the Zoom Video SDK for Web

The screen-share guide in the partner-built Zoom plugin (in the `anthropics/knowledge-work-plugins` repository) shows how to share moving content together with its audio. The calls below are made on `stream`, the media stream returned by `client.getMediaStream()`.

**1. Start the share with audio.** Pass `audio: true` to include system or tab audio. Browsers require a user gesture before audio can be shared, so the call should follow an interaction such as a button click.

```javascript
await stream.startShareScreen(canvas, {
  audio: true,
});
```

**2. Optimize for motion.** For movies and animations, check support, switch the optimization on and confirm that it is enabled.

```javascript
const isSupported = stream.isSupportOptimizedForSharedVideo();
await stream.enableOptimizeForSharedVideo(true);
const isOptimized = stream.isOptimizeForSharedVideoEnabled();
```

**3. Set the quality.** The quality of the shared video is changed with `updateSharedVideoQuality`, and the guide's example uses 720p.

```javascript
await stream.updateSharedVideoQuality(VideoQuality.Video_720P);
```

**4. Control the sound.** One method reports the status of the share audio, and two asynchronous methods silence it and restore it.

```javascript
const audioStatus = stream.getShareAudioStatus();
await stream.muteShareAudio();   // Mute
await stream.unmuteShareAudio(); // Unmute
```

**5. Follow audio changes.** The `share-audio-change` event fires on the client when the share audio state changes. Its payload is `{ state: 'on' | 'off' }`, which an interface can use to show whether the shared sound is on.

```javascript
client.on('share-audio-change', (payload) => {
  console.log('Share audio:', payload.state);
});
```